**Is `updateMask` optional when I send `setPublisherModelConfig` to share data for Claude Opus 5.6? I'd rather keep the request minimal.**

Keep it in. If `updateMask` is missing, the request replaces your other settings for the model, logging for example.

This request is the final step in turning on data sharing on Claude Models on Google Cloud (Google managed), after the Advanced AI Safety Addendum and enabling the model. Send it for `claude-opus-5-6` with two fields:

- `publisherModelConfig.dataSharingEnabledProvider` set to `ANTHROPIC`
- `updateMask` set to `dataSharingEnabledProvider`

Each location you use needs its own request, so a project calling both `global` and `us` sends two. Once data sharing is on, Anthropic has access to your prompts to Claude Opus 5.6 and its responses. Leave it off and contact your account team if you need zero data retention.